**zoom-meeting-sdk-windows: raw audio flags**

The zoom-meeting-sdk-windows skill in the partner-built Zoom plugin (anthropics/knowledge-work-plugins) defines the ffmpeg and ffplay flags for raw audio captured with the Zoom Meeting SDK for Windows. `-f s16le` means signed 16-bit little-endian PCM. `-ar 32000` sets the sample rate, and the skill notes that Zoom uses 32kHz. `-ac 1` means mono, while `-ac 2` is used for stereo. The skill's WAV conversion uses the mono form:

```cmd
ffmpeg -f s16le -ar 32000 -ac 1 -i audio.pcm output.wav
```